**Claude Code**, on the Config page of Claude for Government, is a product switch that stays off until some level turns it on. To give it to just one directory group (a group pushed from the identity provider over SCIM), leave it unset for both the tenant and the organization, and turn it on for the group. If an off has already been saved at the tenant or the organization, that off takes priority over the group's on, so remove it there first with **Reset to default**.